**The `sessionStarted` event of the Zoom Cobrowse SDK**

`sessionStarted` is a Zoom Cobrowse SDK event whose callback receives a session object. Two fields of that object are documented in the Cobrowse SDK API reference of the partner-built Zoom plugin in Anthropic's `knowledge-work-plugins` repository. `session.pin` is the PIN that the agent uses to join, and `session.sessionId` is the unique session ID. With `cobrowse` as the initialized SDK object, the handler is written:

```javascript
cobrowse.on('sessionStarted', (session) => {
  // session.pin - PIN for agent to join
  // session.sessionId - Unique session ID
});
```